Suppose ten people are eligible to vote on a Model Context Protocol (MCP) proposal. Seven attend the meeting, five vote yes, and the author, Wen, starts telling colleagues it passed. Under MCP's SEP-3398 (accepted 2026-10-14), it has not. Accepting a SEP, MCP's formal proposal, takes affirmative votes from more than half of all eligible voters, meaning the current Core Maintainer group with Lead Maintainers and without emeritus members. With ten eligible, Wen needs six.

A majority of the people in the meeting is not enough on its own, and neither an abstention nor an absence counts as approval. Falling short is also different from being rejected. Rejection happens when a majority votes to reject; otherwise the proposal returns for revision or later review. Wen can find the tally, decision, rationale, and follow-up on the SEP PR, where the sponsor records them.